**`list_email_filters` and `create_email_filter`**

These two operation IDs in the Zoom Mail API share a single path and differ only by HTTP method. `list_email_filters` is a `GET` request that lists email filters, while `create_email_filter` is a `POST` request that creates an email filter. Both are recorded under the Settings.Filters tag in the Mail reference of the Zoom plugin for Claude (anthropics/knowledge-work-plugins), relative to the base URL `https://api.zoom.us/v2`.

```
GET  /emails/mailboxes/{email}/settings/filters   # list_email_filters
POST /emails/mailboxes/{email}/settings/filters   # create_email_filter
```